**I ran into the phrase "Covered Models" next to a 30-day figure. What's that about?**

Covered Models are the models that form an exception to Anthropic's usual handling of conversation content on the Claude API. Conversation content means the prompts that you send and the outputs that Claude returns, and by default Anthropic does not retain it.

With a Covered Model, 30-day data retention is required. The requirement does not apply if your organization qualifies to use Covered Models with zero data retention. So two things decide whether the 30 days apply to a request: whether the model is a Covered Model, and whether your organization has qualified to use it with zero data retention.